**We value equities on cash flows. Does the Pitch Agent plugin for Claude build that kind of model, and where do its figures come from?**

It does, through the dcf-model component. DCF stands for Discounted Cash Flow, and the Pitch Agent listing describes dcf-model as creating DCF models for equity valuation. Two data sources are named: SEC filings and analyst reports, from which the component retrieves financial data. It then builds cash flow projections, which the listing calls comprehensive, along with a calculation of WACC, the weighted average cost of capital. The component is one of seven included in the plugin on the Claude marketplace.